**Q: I'm new here and was told to set `ANTHROPIC_GOOGLE_CLOUD_WORKSPACE_ID`. Where do I find that value? I don't think I even have a Claude Console login.**

The workspace ID for Claude Models on Google Cloud (Anthropic managed), the Claude API that Anthropic operates and you reach through a Google Cloud project, is listed in the Claude Console under Settings > Workspaces. You can recognize it by its prefix: it starts with `wrkspc_`.

Without Console access, ask a colleague who has it to look the ID up for you. Make sure they check the right organization. Setting up this platform creates a new Anthropic organization, separate from any your company already has, and workspaces from an older organization don't carry over.